**Can I choose the recipient through a parameter in the email-agent demo's `forward_bugs_to_engineering` action? And what subject line goes out?**

Not in the example as written. This TypeScript action template from anthropics/claude-agent-sdk-demos has no recipient parameter. Its handler hardcodes `engineering@company.com` and sends the forward with `context.sendEmail`, passing `to`, `subject` and `body`:

```typescript
const engineeringTeam = "engineering@company.com";

await context.sendEmail({
  to: engineeringTeam,
  subject: `[${priority}] Bug Report: ${affectedFeature} - ${email.subject}`,
  body: forwardBody
});
```

Here `forwardBody` is the composed message text and `email` is the original report. With priority "P1 - High", feature "Checkout" and original subject "Pay button fails", the subject becomes `[P1 - High] Bug Report: Checkout - Pay button fails`. To reach your own team, edit the constant.